Budgeting for an agent whose model calls stay on US infrastructure means allowing 10% above standard token prices. In Claude Managed Agents, the 1.1x rate applies to model requests in every session running an agent that is pinned to US-only inference, for example one built on Claude Opus 5.6. The pin lives in the agent's model configuration, where `inference_geo` is set to `"us"`. It can be overridden per session at session creation.